Evaluator-optimizer workflows, as defined in Anthropic's "Building Effective AI Agents" guide, use two AI systems in iterative cycles. One system generates content, and the other evaluates it and provides feedback. The cycle repeats until quality standards are met. The guide states that the pattern delivers significant improvements when properly implemented, and it notes a cost: the approach comes with higher token costs.